**Why accept edits mode asks before changing a local plugin**

An approval prompt can appear for an edit even in accept edits mode, and one cause is what the edit touches. If it targets a plugin that Claude Code loaded from a local marketplace folder, Claude Code asks before making it, and default mode does the same. Asking first for these plugin edits was introduced as a change in version 2.1.339 on December 7, 2026.